**Q: I've got a name in my Claude Code plugin's manifest and nothing else. What other information is it good form to add?**

For the manifest, `.claude-plugin/plugin.json`, Anthropic's plugin-structure skill recommends seven metadata fields beyond `name`: `version`, `description`, `author`, `homepage`, `repository`, `license` and `keywords`. The `author` field is an object with `name`, `email` and `url`. The `version` follows semantic versioning, in the form MAJOR.MINOR.PATCH, and `keywords` serve plugin discovery and categorization. The skill's example shows them all:

```json
{
  "name": "plugin-name",
  "version": "1.0.0",
  "description": "Brief explanation of plugin purpose",
  "author": {
    "name": "Author Name",
    "email": "author@example.com",
    "url": "https://example.com"
  },
  "homepage": "https://docs.example.com",
  "repository": "https://github.com/user/plugin-name",
  "license": "MIT",
  "keywords": ["testing", "automation", "ci-cd"]
}
```